Before each weekly review, product manager Samuel clicks through his team's analytics dashboards and retypes signup and usage numbers into his notes. Last week he swapped two digits and had to correct himself in front of the team.

Pulling metrics from analytics dashboards is a task that Claude in Chrome can be used for. Claude Academy lists the use case under the name "Pull metrics from analytics dashboards", tags it Product, and gives it a time of 10 minutes. Samuel gets to it through the Claude Academy use cases page, academy.claude.com/use-cases. Of the page's three headings, Claude.ai, Claude Cowork, and "More ways to use Claude", he needs the third, because the Claude in Chrome use cases are listed there.